A newsroom tool uses a lead agent that delegates fact-finding, drafting and copy-editing to helpers running on different Claude models. The developer wants to give each helper its own allowance and searches for a place to enter three separate limits.

There is no such setting. In a multiagent Claude Managed Agents session, where work is spread over several threads, one session budget is shared across all threads and no per-thread caps exist. She sets a single `max_list_cost` when creating the session, sized for the whole team's work.

Each thread's consumption is priced at its own served model, so the shared total reflects the mix of models used. Threads also pause independently: the platform checks the cap before every model request, so one thread can be paused while another is still completing a request. Her monitoring should not expect every helper to stop at the same moment.